Teams starting Step 1 of a migration with the Claude Code Migration Kit do not need to write their dependency-mapping script from nothing. The kit recommends taking an existing implementation of the dependency-map prompt's contract and adapting it to the codebase at hand. It provides three to choose from:

```
scripts/depmap_python.py
scripts/depmap_ts.mjs
scripts/depmap_c.py
```